**Is `tunnel_domain` optional in `mcp-proxy.yaml`? My routes already name the subdomains.**

No, it's required. In the Docker Compose deployment of MCP tunnels on Claude Platform (research preview), the proxy is the container that sends incoming requests on to your MCP servers. It receives a full hostname, removes the suffix given in `tunnel_domain`, and uses the remaining subdomain as the lookup key in `routes`.

```yaml
tunnel_domain: abcd1234.tunnel.anthropic.com
routes:
  echo: http://hello-mcp:9000
```

With this excerpt of `config/mcp-proxy.yaml`, a request for `echo.abcd1234.tunnel.anthropic.com` is reduced to `echo`, which matches the route to `http://hello-mcp:9000`. The field is mandatory in both install paths, with or without programmatic access.